How long Anthropic takes to review a plugin bundle or MCP connector for its Claude directory has no set answer, because review has no fixed duration. A developer waiting on a decision can still see where things stand at any point: the submission's present state is displayed in the directory's developer portal, found at claude.ai/directory/manage.